# How to turn a repeated instruction into a personal Claude Code skill

A skill is a markdown file of instructions that Claude Code applies automatically when a request calls for it. These steps create one for your own use.

**1. Pick something you keep saying.** The test is simple: anything you have explained to Claude again and again should be written as a skill. Your commit message style is a typical candidate.

**2. Write a `SKILL.md` file.** Open it with YAML frontmatter, placed between two `---` lines, that holds a `name` and a `description`:

```yaml
---
name: commit-style
description: Writes commit messages in my preferred format. Use when writing commit messages.
---
```

**3. Add the instructions.** Everything Claude needs for the task goes underneath the closing `---`. For a commit skill, that means your formatting preferences. For a review skill, it would be your checklist.

**4. Store it with your personal skills.** These belong in `~/.claude/skills`, inside your home directory. On Windows the location is `C:/Users/<your-user>/.claude/skills`. A skill kept there travels with you into every project you work on, which makes the location right for individual preferences: how you phrase commits, how you format documentation, or how you like code explained to you.

**5. Make a request and watch the terminal.** Ask Claude Code to write a commit message in ordinary words. When it matches a skill to what you asked, the terminal shows that skill loading, so you can see that your instructions are in use.